Readings that come directly from an instrument, and were not computed from other values in the same analysis, count as "ground truth" data in the Field Classification Guide of Anthropic's bio-research plugin (instrument-data-to-allotrope skill). A Ct value of 24.5 maps to `cycle-threshold-result`, a measured concentration of 1.5 mg/mL to `mass-concentration` and a count of 2.5e6 cells to `total-cell-count`. The fields `absorbance`, `fluorescence`, `peak-area` and `retention-time` fall in the same category. In the Allotrope Simple Model (ASM), these readings go in the `measurement-document`.